**I heard Claude Code has something called Code Mode now. What is it, and is it on by default?**

No, it is not on by default. Code Mode arrived in Claude Code 2.1.323 as an experimental, opt-in feature, so nothing changes until someone turns it on. In Code Mode, Claude writes JavaScript to call its tools.

The instructions are at https://code.claude.com/docs/en/code-mode. That page serves two audiences: a user who wants to turn Code Mode on, and anyone who needs to turn it off for an organization. The changelog entry for 2.1.323 labels the feature experimental and points to that page for both cases.